**Troubleshooting: teammates in a Claude Code agent team are editing the same files**

*Symptom.* You have an agent team running in Claude Code, and two teammates are making changes to the same file.

*Background.* An agent team is a group of coordinated sessions under a lead, used when you want Claude to divide a project, assign the pieces, and keep the workers in sync. The feature is experimental and disabled by default. Teammates message each other directly, and they share a task list when they have the Task tools.

*Cause.* Coordination is different from file isolation. Agent teams don't isolate teammates in worktrees. A worktree is a separate git checkout that lets a session edit its own copy of the files, and teammates are not given one each.

*Fix within the team.* Partition the work so that each teammate owns a different set of files.

*Fix by changing approach.* If the tasks must touch the same files, isolate them with worktrees through an approach that supports them:

- Sessions you run yourself can each use a separate worktree.
- A session dispatched from agent view (a research preview opened with `claude agents`) moves into a worktree of its own before it edits files.
- Subagents you spawn can each get a worktree.
- For one large change, the `/batch` skill has Claude split it into 5 to 30 subagents, each isolated in a worktree.

Neither worktrees nor `/batch` adds a new coordination style. Worktrees support parallel work without running agents, and `/batch` packages subagents and worktrees together.